A spend reading of `"0"` for a Claude Enterprise member does not always mean that the member spent nothing. The Spend Limits API might return that value while the reading is temporarily unavailable, so the figure serves as information and should not be handled as a transactional record. The number accrues from the start of the current `period`, the window over which the limit is enforced. It arrives as a minor-unit string (cents for USD) that can carry a fraction, for example `"41280.125"`. The field holding it is `period_to_date_spend`.